**Q: I'm building an MCP client and choosing between TypeScript, Swift and Go. Are there any caveats about extension support in those SDKs?**

The community-maintained Model Context Protocol (MCP) Extension Support Matrix has a qualified entry for each of the three:

- The MCP TypeScript SDK supports MCP Apps, the extension for interactive HTML interfaces rendered inline in the conversation, via the `ext-apps` repository.
- The MCP Swift SDK has partial support for MCP Apps.
- The MCP Go SDK has partial support for OAuth Client Credentials, the extension for machine-to-machine auth without interactive user login.

Auth extension support is tracked separately from the core MCP authorization features, so for Go, check the extension's specification and the `ext-auth` repository for the latest status. Extensions are opt-in, and both client and server must declare them in the `extensions` field of their capabilities.